How much a Haiku model thinks is controlled in two incompatible ways, so a shared request builder needs a branch per model. One branch sets a manual extended thinking budget through `budget_tokens` and leaves out `effort`, which that model lacks; this is Claude Haiku 4.5. The other branch must drop `budget_tokens`, which draws a 400, and rely on adaptive thinking with an `effort` level between `low` and `max`, defaulting to `medium`; this is Claude Haiku 5.5.